The Litera connector for Claude is presented in its listing as "Built for firm governance," and two controls stand behind that description. Results are limited to what the signed-in user is authorized to see. Separately, the firm's tenant administrator decides who can use the connector and which of its capabilities are enabled.